Readers of the earnings preview are warned that its content came from AI and needs checking. "Analysis is AI-generated — please confirm all outputs" is the first thing on page 1, and the same banner heads the appendix of data sources and calculations. Both placements are written into the HTML of `report-template.md`, which the earnings-preview-beta skill of the S&P Global plugin uses as the basis for its single-company reports.